**Google sign-in in Claude Code's `/login`**

Google sign-in became an option in the `/login` command with Claude Code 2.1.340 (December 8, 2026). It was added for organizations that meet two conditions: they use Vertex AI, and they are managed in Anthropic's Enterprise Admin Console. For those organizations, the Google sign-in is used instead of the user's own gcloud credentials.